A platform engineer supports a group of analysts and has been asked to move an AI-assisted process from a trial into daily use. Before spending an hour on a conference talk, he wants to know whether it covers the engineering side or only the business case.

The Code w/ Claude 2026 session "Fighting financial crime with Claude Cowork" listed four topics, and they are technical ones: in-house MCPs, MCP gateways, evals, and deploying critical workflows in production for analyst teams. The last of these matches his assignment directly, since his users are analysts and his task is a production rollout. The session framed these topics around using Claude Cowork to optimize high-stakes workflows and fight financial crime. He can watch the recording from the session's page on claude.com.